An organization that wants Claude or Claude Console accounts to exist before anyone's first login, and to disappear once a person is unassigned in the Identity Provider (IdP), needs SCIM directory sync. With group mappings off, an assignment to the IdP app grants membership in every organization joined to the parent organization, and role or seat type changes remain manual work. Team plans and Console organizations joined to a Team plan's parent organization cannot use it; Enterprise plans and Console organizations with their own or an Enterprise parent organization can.